# Social Posts and Emails Compared in the canva-creator Skill

The worked example for canva-creator, a skill in Anthropic's small-business plugin, runs through four stages: posting calendar, Canva asset generation, caption drafts and HubSpot staging. Social posts pass through all four. Email rows take a shorter route.

| Stage | Social post | Email |
|---|---|---|
| 1. Posting calendar | Row with an asset type such as "Square post" | Row with the asset type "Email (text)" |
| 2. Canva asset generation | Designs created and exported | Skipped entirely |
| 3. Caption drafts | A separate caption per post | Subject, preheader and body as plain prose |
| 4. HubSpot staging | Queued with SCHEDULED status | Not staged; handed to the owner |

**Writing.** For social channels, Claude drafts each caption in the voice the brief sets, and the owner approves it or asks for edits, such as adding a price, ahead of staging. For email, Stage 3 produces the text inline with no design work. The sample email for Jun 5 opens with these two lines, the second being the preheader that accompanies the subject:

```
Subject: Linen that actually breathes
Preheader: New summer styles in — plus a small gift if you grab two.
```

**Delivery.** In Stage 4 Claude creates a HubSpot campaign with a name, a start date and an end date, and lists the queued social posts by time, channel and caption preview. Emails stay out of that queue. The owner copies the draft into their own email tool when ready to send. The example's handoff message gives the reason: "We don't stage emails directly; that lets you preview the formatting in your sending platform first."